**Claude Opus 5.5: specifications, platforms and request rules**

Anthropic launched Claude Opus 5.5, model ID `claude-opus-5-5`, on September 22, 2026. It is built for long-running agentic coding and knowledge work. The context window holds 1M tokens, a response can run to 128k output tokens, and adaptive thinking is always on. Pricing is $4 / $20 USD per MTok (million tokens), lower than the $5 / $25 USD of Claude Opus 5.

Five platforms serve the model: the Claude API, Claude in Amazon Bedrock, Claude Platform on AWS, Claude Models on Google Cloud (Google managed), and Claude in Microsoft Foundry. Fast mode, which is a research preview, is offered for Claude Opus 5.5 on the Claude API.

Always-on thinking shapes how a request is written. Claude Opus 5.5 answers `thinking: {"type": "disabled"}` with a 400 error, and it does the same for `thinking: {"type": "enabled", ...}`. The correct request leaves the `thinking` field out altogether. A developer who wants more or less thinking adjusts the effort parameter.

Tool selection has a similar restriction. The `tool_choice` types `any` and `tool`, which force tool use, return a 400 error on Claude Opus 5.5, just as they do on Claude Fable 5.1. The replacement is `auto` combined with strict tool use.

Computer use is the rule that differs between platforms. On the Claude API and on Claude Models on Google Cloud (Google managed), Claude Opus 5.5 needs the `computer_toolset_20260801` toolset, and the older `computer_20251124` tool produces a 400 error. Amazon Bedrock continues to accept `computer_20251124` for this model.